`user.interrupt` on a child thread in Claude Managed Agents (beta) suppresses the report that the child normally sends to the primary thread's agent when a turn ends. While that agent waits on the interrupted child, it doesn't begin another turn. It resumes once something else reaches it, such as a `user.message` event or a report from a different thread.